When an end customer's Anthropic program has no effect on traffic through Amazon Bedrock or Claude Models on Google Cloud (Google managed), one cause to check is the account that sent the traffic. Putting a user profile ID, the identifier of one end customer, on each request isn't enough on these two cloud platforms. Anthropic can trace the ID back to the platform's user profile only if the sending AWS account or Google Cloud project has been linked to the platform's Anthropic organization. Cloud account linking is the step that supplies this connection.